OpenTelemetry API tracing has two separate data-handling statuses on Claude Platform. For zero data retention (ZDR), the status is Eligible, and restrictions apply to Covered Models. For HIPAA, the status is Not eligible, with one allowance: HIPAA organizations can export metadata. Delivery also changes who holds the data. Once the Claude API hands spans to your OTLP endpoint, the service that you chose keeps them outside Anthropic, and that service's retention and access controls govern them.